**Questions and answers on running the knowledge-wiki quickstart**

The knowledge-wiki quickstart in anthropics/claude-quickstarts distills documents into a wiki that agents query. These answers cover access, credentials, input files and records.

*What platform does it need?*
It runs entirely on Managed Agents, which is in beta and provides the memory stores, agents, sessions and dynamic workflows. API organizations have it enabled by default. Locally, the notebook requires Python 3.11 or later and version 2.0 or later of the public `anthropic` Python SDK, which sends the beta headers.

*What if `client.beta.agents.create` returns a permission error?*
Ask your organization's admin.

*Must an API key be passed to the client?*
No. A client built with no credential arguments uses the standard Anthropic credential chain. It finds whichever applies to you among `ANTHROPIC_API_KEY` (from the environment or a `.env` file), a profile from `ant auth login` with `ant` CLI version 2.0 or later, and Workload Identity Federation.

*How do I use my own documents?*
Point `COOKBOOK_DOCS` at a folder of provenance-stamped `.txt` files. For PDFs, Word, Excel, PowerPoint and email, `kw.normalize_any` does the conversion to text.

*Is converting every file safe?*
The README treats Office files from a counterparty as untrusted input. It advises converting them in a container or on a machine you don't mind exposing to a malformed file, or turning them into text first with a tool you trust.

*Why did my run records disappear?*
They are written to a new folder under the system's temporary directory, readable only by you, and most systems clear it on restart. On Linux the path is `/tmp/knowledge_wiki-<uid>/runs/`. Set `COOKBOOK_RECORDS_DIR` to store them somewhere lasting.